A call-center vendor sells a tool that suggests replies to human agents during calls, so response time matters. It deploys Claude Fable 5.2 on Google Cloud for some customers and on Microsoft's cloud for others, and the developer hopes one request template covers them all.

Fast mode fits the need, but it is switched on differently by platform. On Claude Models on Google Cloud (Anthropic managed), the request sets `speed: "fast"`. Claude Models on Google Cloud (Google managed) uses the same setting, and Google Cloud sets the prices there.

Claude in Microsoft Foundry works another way. Fast mode is supported for deployments hosted on Anthropic, and it has its own model ID. The developer sends requests to a `claude-fable-5-2-fast` deployment and leaves `speed` out. The vendor therefore needs two templates: one with the `speed` field for both Google Cloud options, and one without it for Foundry.